`betas` is an optional list of strings on the `anthropic_beta_vault_credential` resource of the Anthropic Terraform provider. Its values are sent in the `anthropic-beta` header, in addition to `managed-agents-2026-04-01`, which is always sent, and the provider's own `betas`. A change to only this list updates the resource in place. If the API stops accepting one of the values, correct the list and run:

```shell
terraform apply -refresh=false
```